**Three of my Claude Managed Agents dream failures have `error.type` values starting with `input_`. I'm new to this. How do I tell them apart?**

Each one names the input that caused the failure. A dream (research preview) takes one memory store and 1 to 100 past sessions as inputs, and these errors concern them:

- `input_memory_store_too_large`: the memory store you passed exceeds the pipeline's size limit.
- `input_memory_store_unavailable`: that store was archived or deleted after the dream was created.
- `input_session_unavailable`: one of the input sessions was deleted after the dream was created.

The first is about size. For the other two, look for whatever removed the input once the dream existed. Note the difference: the store error covers archiving and deletion, while the session error is raised for deletion. Other error types exist beyond these.